**Web search tool: citations become mandatory for `search_result` blocks**

The web search tool in the Claude API gives Claude current web content with cited sources. Its presence in a request removes an option that `search_result` blocks (your own citable text) normally have: they can no longer leave citations disabled. Each such block in that request needs citations turned on, whether it sits in the user message or comes back in a tool result. Because disabled is the default, the field has to be written explicitly:

```json
"citations": { "enabled": true }
```